**Can people on our third-party deployment of Claude Desktop get slide decks out of Claude? I only see chat answers.**

Yes, through two features called Design and Slides. In Claude Desktop on third-party (3P), users can ask Claude for a slide deck or for a design, such as a wireframe, and then edit the result directly in the artifact. Your organization can also provide design systems, which are brand and style templates that Claude follows when it creates designs and slides.

If you don't see the features, check two things. Design and Slides are off by default, so an administrator has to turn them on. They also require Claude Desktop 4.16336.0 or later.